Short alt-text captions for a photo library don't call for much deliberation, so the Python job that polishes them turned reasoning off on Claude Opus 5 to spend fewer tokens:

```python
client.messages.create(
    model="claude-opus-5",
    max_tokens=16000,
    thinking={"type": "disabled"},
    messages=[{"role": "user", "content": "..."}],
)
```

On Claude Opus 5.6, that setting draws a 400 error from the Messages API, since thinking is always on. The replacement is a lower effort level, the control for how much the model thinks. The developer removes `thinking` (setting its type to `"adaptive"` works too) and passes `low` effort through `output_config`:

```python
client.messages.create(
    model="claude-opus-5-6",
    max_tokens=16000,
    output_config={"effort": "low"},
    messages=[{"role": "user", "content": "..."}],
)
```

Low effort reduces thinking on Claude Opus 5.6; it doesn't switch thinking off.